**Q: I'm new to Enterprise Frontier Safeguards. What does "onboarding" a customer actually do, and can I send their traffic right away?**

Onboarding is a request to Anthropic to approve one customer's user profile for Enterprise Frontier Safeguards (EFS) on Claude Platform. Hold their traffic back for now: until the approval comes through, Anthropic can refuse that customer's requests in a workspace that has EFS turned on.

The standard flow opens with three steps. First, check that the customer is eligible. Second, create a user profile for them and mark it as eligible. Third, wait for Anthropic to approve it. The approval is Anthropic's decision, so finishing the first two steps on your side doesn't complete the onboarding.